Being asked what to emphasize or how the output should be structured is a normal part of starting a task in Claude Cowork. Such questions may come right after the first prompt, and answering them leads to a more finished deliverable, such as a revenue comparison chart for a board meeting. Progress is then visible as a list of steps, with Claude marking each step done as the work proceeds.